# Writing an Agent's System Prompt in a Claude Code Plugin

In a Claude Code plugin, an agent is an autonomous subprocess defined in a Markdown file, and the body of that file becomes the agent's system prompt. The agent-development skill, one of the skills in the plugin-dev toolkit in the `anthropics/claude-plugins-official` repository, sets out how this prompt should be written.

The first rule concerns voice. The prompt addresses the agent in second person, with phrases such as "You are..." and "You will...". First-person wording such as "I am..." or "I will..." is on the skill's list of things to avoid.

The second set of rules concerns content. A good prompt, according to the skill, is specific about the agent's responsibilities, lays out a step-by-step process, defines the output format, includes quality standards and addresses edge cases. The matching mistakes are being vague or generic, omitting process steps, leaving the output format undefined, skipping quality guidance and ignoring error cases.

Length is bounded as well. The skill advises keeping the prompt under 10,000 characters. Its validation rules give a permitted range of 20-10,000 characters, name 500-3,000 characters as best, and ask for clear responsibilities, process and output format.

These qualities can be checked once the prompt exists. The skill's test for a system prompt starts by giving the agent a typical task. The author then checks that the agent follows the process steps, verifies that the output format is correct, tries the edge cases mentioned in the prompt, and confirms that the quality standards are met.